Splitting one plan's monthly Claude API credits between two Claude Console organizations isn't an option, and neither is feeding one organization from two plans. Both limits come from the one-to-one link used for Claude Max, Ultra, and Team API credits. A developer who belongs to several organizations should pick the one they plan to build in, because changing it afterward goes through support.